# Choosing among `PreToolUse`, `PermissionRequest` and `Notification` in Claude Code

Hooks are handlers that Claude Code runs at set points in a session. Three events sit close to tool permissions, and they fire at different moments.

**You want to inspect every tool call.** Use `PreToolUse`. It runs ahead of each call regardless of whether permission is needed.

**You want to act only on calls that need approval.** Use `PermissionRequest`. It fires when Claude Code is about to ask you to permit a tool, or when Claude Code would otherwise auto-deny a call that has no way to prompt. The hook can allow or deny on your behalf through its decision control, and it matches on tool name using the same values as `PreToolUse`.

**You want an alert the instant Claude asks.** `PermissionRequest` is again the choice. A `Notification` hook with the `permission_prompt` type arrives later, once the prompt has waited about six seconds.

**You want an alert for a sandboxed command's network request.** This is the exception. `PermissionRequest` hooks don't run for that prompt, so use `Notification` with the `permission_prompt` type.

**You run `claude -p` with nobody watching.** A permission host is something that receives prompts for the run, such as a `--permission-prompt-tool` or an Agent SDK `canUseTool` callback. In a `-p` run that has no host and is outside `dontAsk` mode, no one can answer a prompt. Any call that would prompt is denied unless something approves it, and a `PermissionRequest` hook is one such approver.

**You want to intercept `EndConversation`.** Neither `PreToolUse` nor `PermissionRequest` fires for that tool.